**We keep agent know-how in our repo. Is listing skills on the agent the only way to get them into a session?**

There are two routes. In Claude Managed Agents (beta), skills (reusable, filesystem-based packages of domain expertise) reach an agent either attached through the agent's `skills` array or loaded from a GitHub repository mounted on the session.

Attaching happens on the agent definition, shown here with the Python SDK:

```python
agent = client.beta.agents.create(
    name="Financial Agent",
    model="claude-opus-5-6",
    system="You are a financial analysis agent.",
    skills=[{"type": "anthropic", "skill_id": "xlsx"}],
)
```

The second route suits your case. When a session mounts a repository via the `github_repository` resource, the root `.claude/skills` directory is scanned at session start, and skills in `.claude/skills/<skill-name>/` become available. With either route, the agent uses a skill automatically when it is relevant.